While moving a moving-company quote bot to Claude Opus 5.5, a developer compares two requests with the `prefix_diff.py` script and finds:

```
! messages[i] re-sent with a different set of thinking blocks
```

The line belongs to the preserved-thinking chain check on the Claude API, which fails as `predecessor_missing` or `predecessor_reordered` when a thinking block vanishes from the middle or changes position. Four places deserve a look. A filter on `type == "thinking"` may be removing blocks. A serializer may discard block types it does not know, or skip empty `thinking` blocks. A hand-rolled stream parser may lose the `signature_delta`. Retry logic may strip blocks and resend without keeping a record.

Whichever applies, replay a contiguous window of the original blocks and make any unavoidable strip deterministic and recorded.